Some dates affect a whole group of stocks at once. Lena, who covers restaurant chains, has noticed that a big sector gathering or a monthly customer-count report can matter as much as any single company's news, and she wants those dates tracked too.

In the catalyst-calendar skill, part of the equity-research plugin in Anthropic's anthropics/financial-services repository, these are called industry events, one of four categories of upcoming catalysts. The skill tracks four kinds. Major conferences are recorded with their dates and which companies are presenting. Trade shows and expos are a second kind. Regulatory comment periods or rulings are a third. The fourth is industry data releases, such as monthly sales or traffic. Lena's sector gathering fits the conference item, and her monthly report fits the data releases item.